AI Fluency for Scientists (beta) on Claude Academy includes an exercise that starts with a new chat on claude.ai. The learner names their field and asks Claude to pick a real task for each of four kinds of work: coming up with ideas, gathering data, analyzing data, and writing. Claude is asked to diagram each workflow in the chat, label every step and suggest whether the person or the AI does it. The learner then finds one AI step they would keep and one of their own steps they would hand over.